Claude Design is used at Mid-Ohio Food Collective to combine its UI partners' Figma designs with requirements gathered in customer interviews. The team is turning the result into a single design system and modern UI for every application in FreshTrak, its pantry and food bank platform. Director of Software Engineering Mark Mollenkopf said in Anthropic's case study: "Converting Figma to a design system has enabled us to accelerate what we're doing on our new application."